While building an internal coding assistant, Daniel fetches a review workflow's instruction file from a Model Context Protocol (MCP) server and considers the job done. His prototype treats any successful fetch as meaning that the workflow is now switched on, and a reviewer flags this.

The reviewer is right. Under the MCP Skills extension (`io.modelcontextprotocol/skills`), a skill's instructions live in `SKILL.md`, and reading that file through `resources/read` does not itself activate the skill. Activation belongs to the host, the application that connects the model to MCP servers.

To load a skill such as `skill://code-review/SKILL.md`, Daniel's assistant routes the read through its skill-loading path. That path verifies the content and applies any user approval that is required, and only afterwards does it load the skill into the model's context. A plain read that bypasses this path leaves the skill inactive.